The ticket-triage skill in Anthropic's customer-support plugin lists five priority escalation triggers, conditions under which Claude is told to bump a ticket's P1–P4 priority up automatically. They are: the customer has been waiting longer than the SLA (service-level agreement) allows; multiple customers report the same issue, meaning a pattern is detected; the customer explicitly escalates or mentions executive involvement; a workaround that was in place stops working; or the issue expands in scope, with more users, more data or new symptoms.